# How to finish a cleanup with `claude purge` in Claude Code

`claude purge` is the Claude Code command for clearing local data, and `claude purge <path>` points it at a specific folder. A run can end with some data left behind, and the message names what stayed. Work through these steps.

**1. Run it where it can prompt.** The command can't prompt when its streams are piped or redirected. Two messages describe the two combinations:

- `Claude Code can't show a prompt here: stdout and stderr are both piped or redirected`
- `Claude Code can't prompt here: stdin and stdout are both piped or redirected`

If either one appears, look at which pair of streams it names and run the command without those pipes or redirects.

**2. Handle a similarly named folder.** The message `Sessions stay for a folder with a similar name` names another folder. Ask one question before acting: is that folder the old path of this project? Only when the answer is yes should you purge it:

```bash
claude purge <path>
```

If the folder is something else that happens to have a similar name, leave it alone.

**3. Handle git worktrees.** Transcripts from worktrees are flagged with `Transcripts stay for sessions in <path>` or `Transcripts may stay for any git worktrees`. Take the worktrees one at a time. Confirm that the worktree belongs to this project, and after that run `claude purge <path>` with the worktree's path.

In steps 2 and 3, the check that the folder is part of this project comes before the second purge.